Each approval in Nkechi's setup involves a slow database lookup, and sometimes the agent's request fails even though her logs show that she approved it a moment later. The cause is the timer in srt-proxy, the standalone proxy of Anthropic's Sandbox Runtime. Her approval program is the decider, the separate process that gives a verdict on each request. There is one timer, and it belongs to the proxy: it waits 5 seconds for each verdict and then answers the client 503 with `X-Deny-Reason: decider_unavailable`. A verdict for that request id that arrives afterwards is dropped without effect, which is why her late allow did nothing. The proxy also forgets ids more than 4096 below the newest one and drops late messages for them. Nkechi's lookups have to finish inside the 5 seconds.